**CA added to the Claude Enterprise MCP tunnel, Owner's part finished. What's left on the Kubernetes side for "Your own CA"?**

Three things remain. First, replace the `certificates` block in the Helm chart's `values.yaml`:

```yaml
certificates:
  caSecret: tunnel-ca
```

Second, create the Secret that gives the CA to the setup component. Run this from the directory that holds the `ca.crt` and `ca.key` to deploy, and change the namespace if your install has another name:

```bash
kubectl -n mcp-tunnel create secret generic tunnel-ca \
  --from-file=ca.crt --from-file=ca.key
```

Third, secure the key. For a CA that you just created, move `ca.key` from the directory where you created it to your secrets manager. For a reused CA, delete your working copy of `ca.key`. The key in the Secret remains readable by anyone who can read the namespace's Secrets.